**Test plan: user profile handling in a Claude API gateway (Python SDK)**

*Scope.* The gateway resells API access, so each customer company has a `passthrough` user profile, the type for a company that buys API access from you. The test workspace has no user profile attached. The call under test:

```python
message = client.messages.create(
    model="claude-opus-5-6",
    max_tokens=1024,
    messages=[{"role": "user", "content": "Hello, Claude"}],
    user_profile_id=profile_id,
)
```

**Case 1: malformed ID.** Set `profile_id` to `not-a-profile`. Expect a `400` of type `invalid_request_error`, and expect the same call with a real ID to succeed.

**Case 2: another organization's ID.** Use a well-formed `uprof_` ID created in a different organization. Outside Microsoft Foundry, this mismatch can fail the check with the same `400`. On a Foundry deployment hosted on Anthropic, the comparable cause is that the organization holding the Foundry resource isn't linked to the one that created the profile.

**Case 3: batch with the Case 2 ID.** Creation should succeed, because only the format is checked at that point unless the workspace has a user profile attached. Assert on the results: an ID that fails the rest of the check leaves every request `errored` with an `invalid_request_error`.

**Case 4: one ID per conversation.** Assert that every turn and every token counting request carries the same `passthrough` ID. Switching between it and another ID, or none, lets the API drop earlier thinking blocks, so `claude-opus-5-6` would answer without that reasoning, and token counts can omit those blocks.

**Case 5: message thread after a switch.** Force a switch and continue the thread. A direct request returns `404`. The SDK thread helper then replays the conversation in a new thread.